JSDoc comments written above a tool's code do not become its description in v1 of the MCP (Model Context Protocol) TypeScript SDK, because they are not automatically extracted. The Node/TypeScript guide in Anthropic's mcp-builder skill lists this among its tool requirements for existing v1 projects. The explanation of what the tool does must be set directly in the tool's config, through the `description` field of `registerTool`:

```typescript
description: "What the tool does",
```